**Am I right that the reconciliation skill in the Automations.app DV360 plugin only compares numbers against Floodlight?**

No, it reaches further than Floodlight. The skill is `dv360-attribution-reconciliation`, part of the Display & Video 360 Skills - Automations.app plugin in the Claude marketplace. Its listing says it reconciles performance in Google Display & Video 360 (DV360) with Floodlight, Campaign Manager 360, commerce or analytics reports. Floodlight is the first of four kinds of reports named there, so a comparison of DV360 results against Campaign Manager 360, a commerce report or an analytics report also falls within what the skill is described as doing. It is one of the plugin's 12 AI agent skills.